**Claude answers in a shared channel but adds a note first**

When every Slack workspace sharing a channel belongs to the same Claude organization, Claude Tag works there: it completes the request using the organization's default settings. It may first post a line in the thread that resembles its shared-channel refusals, which can make an admin suspect a fault where none exists. The text to look for begins "This channel is open to more than one Slack workspace", and unlike those refusals it accompanies an actual reply.